A pre-configured lung biopsy case lets a user watch a prior authorization review run from start to finish. With the sample files, the ICD-10 and CMS Coverage MCP calls are made as usual, and the one step left out is the NPI MCP lookup for the sample provider alone. This is demo mode, which starts when the case files in `assets/sample/` are used with the Prior Authorization Review Skill from Anthropic's Claude for Healthcare plugin.